Emeka administers servers for a logistics startup and discovers that the Docker container running Claude Code starts as root. He wants to stop anything inside from gaining more power than it began with. Four options from a hardened container configuration cover this:

```bash
docker run \
  --cap-drop ALL \
  --security-opt no-new-privileges \
  --security-opt seccomp=/path/to/seccomp-profile.json \
  --user 1000:1000 \
  agent-image
```

`--cap-drop ALL` removes Linux capabilities like `NET_ADMIN` and `SYS_ADMIN` that could enable privilege escalation. `--security-opt no-new-privileges` prevents processes from gaining privileges through setuid binaries. `--user 1000:1000` runs the agent as a non-root user, fixing the problem Emeka noticed. The `seccomp` option restricts which syscalls are available: Docker's default blocks about 44, and a custom profile can block more. The same options apply to a container running a Claude Agent SDK application.